**ID prefixes `sthr_`, `sesn_` and `agent_` in Managed Agents**

The prefixes `sthr_`, `sesn_` and `agent_` show what kind of resource an ID refers to in the example response of Archive Session Thread, a Claude API endpoint in the Managed Agents beta. `sthr_` begins the session thread's ID, `sesn_` begins the session's ID, and `agent_` begins the agent's ID. An excerpt of the response:

```json
{
  "id": "sthr_011CZkZVWa6oJjw1rgXZpnBt",
  "agent": {"id": "agent_011CZkYqphY8vELVzwCUpqiQ"},
  "session_id": "sesn_011CZkZAtmR3yMPDzynEDxu7"
}
```